Two people at a small design agency see Claude Code refuse to work, with one of these lines:

```text
Credit balance is too low
Credit balance too low · Add funds: https://platform.claude.com/settings/billing
```

The error has two possible meanings, and the two colleagues happen to illustrate both. Oskar's scripts run on the agency's Console organization, which has run out of prepaid credits; he needs to add credits at platform.claude.com/settings/billing. Lucia pays for a Claude subscription and meant to use it, but Claude Code is sending her requests with a Console API key instead. She can confirm this by running `/status` and checking the `API key` row. Working out which case applies comes first, since Oskar's fix is to add funds and Lucia's is to stop using the key.